"Where's the back button?" asks a developer whose theater-night concierge opens a show's page and must then return to the listings. She was about to define a custom tool for it.

None is needed. The browser use tool (`browser_toolset_20260801`) on the Claude API has no separate history members; a supported model such as `claude-opus-4-8` passes `"back"`, `"forward"`, or `"reload"` as the `url` of `navigate`:

```json
{ "url": "back" }
```

Her `navigate` handler accepts those three keywords first. Anything else is an address. A URL without a scheme is treated as `https://`, only `http` and `https` are loaded, and any other scheme (`javascript:`, `file:`, `data:`, `chrome:`) gets an error result. The scheme check should use a URL parser rather than a string prefix. The API doesn't filter the URLs that Claude opens, so the refusal has to come from her handler.